**Someone told me we must mirror the Claude Enterprise MCP tunnel chart into our own registry before Argo CD can take a new release. True for everyone?**

Only for Argo CD versions earlier than 3.1. On those, you copy the verified chart to a registry that you control, one that has immutable tags, and then set the chart's exact version in the Application.

Argo CD 3.1 or later uses a different step: you set the chart's digest in `targetRevision`.

The timing is identical on both paths. A new release begins with the upgrade procedure, which verifies and prepares it, and you set the chart only after the upgrade's checks pass. Then start a manual sync and watch the rollout with `kubectl -n mcp-tunnel rollout status deployment/mcp-tunnel`.